**When does testing get figured out in an AI-assisted COBOL migration, and who decides what's enough?**

In Anthropic's approach to COBOL modernization, testing and validation are defined during planning, before any code changes. AI designs preliminary function tests, which verify that migrated code produces outputs identical to those of the legacy COBOL. The human team then makes three decisions: whether those tests are sufficient, which business scenarios need manual validation by subject-matter experts, and what performance benchmarks the modernized components have to meet. So AI drafts the first tests, and the judgment about adequacy stays with the team.